Tomás is a platform engineer who has read a short description of a code-scanning product but wants to watch it run from start to finish before raising it with his team. He also wonders what the builders say about rollout.

Anthropic's webinar "Claude Security: Putting Claude to Work for Defenders" is available on demand. It features a demo of Claude Security as a full walkthrough: it starts with the first scan, moves to a validated finding, and ends with a targeted patch worked through in Claude Code.

A Q&A with the team that built Claude Security follows, and Anthropic invited deployment, integration, and roadmap questions for it. The webinar's other listed topics are why Anthropic built the product, where it fits in existing workflows, and what Anthropic learned from hundreds of teams during the preview.